Every Friday, a legal-tech engineer types a dozen test questions into the firm's contract search and eyeballs whether the results look right. Her manager wants a repeatable score instead of an impression.

Pass@k gives her one. It is the retrieval metric used in the Claude Cookbook guide "Enhancing RAG with contextual retrieval" (September 13, 2024) to evaluate a Retrieval Augmented Generation (RAG) pipeline for Claude. Each evaluation query is paired with a "golden" chunk or document, the one that retrieval should find. Pass@k then asks a yes-or-no question per query: did the golden item show up within the first k documents retrieved? With k set to 10, Pass@10 checks the top ten results. To adopt it, she records a golden chunk for each of her test questions and compares Pass@k before and after each change.